Every service at a farm-equipment rental marketplace gets its permissions through AWS IAM, and the platform engineer wants the new listing-cleanup job to follow the same pattern. The job uploads files, processes thousands of listings in bulk and sometimes runs code to fix price tables.

Claude Platform on AWS covers this. Launched on May 11, 2026, it brought the Claude API to infrastructure that Anthropic manages and that developers reach through AWS. Authentication uses IAM, and billing goes through AWS.

At launch, native AWS endpoints gave access to the full Messages API, the Files API, the Message Batches API, Claude Managed Agents, Agent Skills, code execution and tool use. The cleanup job can therefore use the Files API for uploads, the Message Batches API for bulk work and code execution for the price tables.